**Do I have to declare a Bash tool and a file editor separately so that Claude can write and run Python in code execution?**

A single definition is enough. Adding `{"type": "code_execution_20250825", "name": "code_execution"}` to the `tools` of a Claude API request automatically gives the model two capabilities: Bash commands, and file operations for creating, viewing and editing files.

Python execution comes from using them together. A supported model such as `claude-opus-5-6` writes the script through the file operations sub-tool, then launches it with a Bash command. Python is already installed in the container, so no setup step is needed. The model may use either capability or both, in any combination, within one request.